**A colleague says prompt caching "doesn't work on Bedrock," which surprised me. Our code sets `cache_control` at the top level of the request. Who's right?**

Your colleague is only partly right. Prompt caching is a supported Claude feature on Amazon Bedrock's `bedrock-runtime` endpoint. The unsupported piece is automatic prompt caching, which is the mode you turn on with the top-level `cache_control` field, and that is what your code uses. To cache prompts on `bedrock-runtime`, remove the top-level `cache_control` field and switch to explicit cache breakpoints, where you mark the cache points in the prompt yourself.